**Q: Usual method for picking which chunks to send to Claude in RAG?**

Semantic search is the most common approach. In a RAG (retrieval-augmented generation) pipeline, a document is split into text chunks, and the system has to find the ones most relevant to a user's question. Semantic search does this with text embeddings, which are numerical representations of the meaning contained in a text. The embeddings capture the actual meaning of both sides of the match, the user's question and each text chunk. Claude can't generate embeddings directly, so this step needs a specialized embedding model. On Google Cloud's Vertex AI, the Claude Academy course uses `text-embedding-005` for it.